The Batch API on Claude Platform cuts the price of a request by 50%. The discount applies to every token in the request, and tokens served through prompt caching are included. What a developer gives up is immediacy: results can arrive at any point within 24 hours, so the Batch API suits only work that can wait that long.